**I'm new to administering Claude Enterprise and nervous about locking in the wrong connector setup. Are these choices permanent?**

They aren't. Connector settings are freely reversible, and you change them in your organization settings. That covers three things: which connectors (links between Claude and other applications) you have added, which groups each one is scoped to, and whether access is read-only or read-write.

A group that starts read-only on a wiki can be given write access later, and a connector can be added to or removed from a group. One caution applies when you reduce access. Revoking write access or removing a connector breaks workflows that members built on it, so announce the change.